**Lecture notes: five ways a refusal survives fallback, ranked**

In the Claude API, fallback means retrying a refused request on another model. It doesn't promise an answer. When a response with `stop_reason` set to `refusal` returns anyway, five causes are likely. They are ranked here from most to least common.

**First: all models declined.** What you hold is the final model's refusal. Read `model` to learn which model that was.

**Second: an excluded category.** Server-side fallback never retries certain refusal categories.

**Third: no model under default routing.** With server-side fallback set to `"default"`, some categories have no recommended model. The second and third causes both depend on the category, but they differ. One is an exclusion from retrying, and the other arises under the `"default"` setting.

**Fourth: the fallback model couldn't run.** If it was rate limited or overloaded, `stop_details.recommended_model` names a model. Other cases exist in which no fallback runs, so these two conditions are not the full list.

**Fifth: the request went out without fallback.** Look at retry handlers, background workers and subagents, any of which can send a request without it. For client-side fallback, the middleware acts only on calls to the beta Messages methods.

**Method.** Work out the cause from the response. Then, if the category allows a retry, send the request to another model yourself.

*Exercise.* A background worker returns a refusal although the main chat path has fallback configured. Which cause deserves an early look? The fifth, since the worker may never have used fallback.